**There's a `cost_usd` figure in our eval report, but I can't find where the runner writes it. Where does it come from?**

It is derived after the run; the runner doesn't compute cost. In the `/claude-api build-eval` layout, `cost_usd` comes from each `results.jsonl` row's `model` × `usage`, plus `judge_model` × `judge_usage` when those fields are present. The full viewer does the calculation when it is on disk. Cache writes are priced at 1.25× the input price, and cache-read pricing differs by model.

Since cost is worked out from the model recorded on the row, swapping models can't carry over a stale rate. For a model-graded eval, make sure the judge fields are recorded, because without them up to half the real cost is invisible.